No formal statistical test compares adverse events between trial arms: the comparison stays descriptive, and a risk difference may be added where clinically relevant. Events are coded in MedDRA by System Organ Class and Preferred Term. Tables then count participants with any event, events rated Possible, Probable or Definite in relation to treatment, Grade 3–4 events under CTCAE grading, serious events, events causing dose reduction or discontinuation, and fatal events (Grade 5). This plan is subsection 9.4.4 of the protocol written by the clinical-trial-protocol skill in Anthropic's anthropics/life-sciences repository.